`//` and `/` are two ways to begin a path pattern in the Claude Agent SDK's `allowed_tools` and `disallowed_tools` options (TypeScript: `allowedTools` and `disallowedTools`), and they point to different places. A double slash marks an absolute path, so `Edit(//secrets/**)` refers to `/secrets` on disk. A single slash is resolved inside the session's working directory, so `Edit(/secrets/**)` refers to the `secrets` directory found there. `Edit` rules govern the built-in tools that write files.